**Choosing the Claude Haiku 5.5 ID on a cloud platform**

The platform decides which model ID to write when leaving Claude Haiku 3.5 for Claude Haiku 5.5. An Amazon Bedrock integration looks up and uses the Claude Haiku 5.5 ID given for Bedrock. An integration on Claude Models on Google Cloud (Google managed) finds its old ID, the one with an `@` before the date, and swaps it out. The old string is `claude-3-5-haiku@20241022`, and the new one is:

```text
claude-haiku-5-5
```